**I'm new to Zoom's API and the webinar scope names look like alphabet soup. Is there a pattern to them?**

There is. In the granular scopes reference bundled with the Zoom plugin in Anthropic's knowledge-work-plugins repository, webinar scopes take the form `webinar:<action>:<resource>`. The action slot holds one of four words: `read`, `write`, `update` or `delete`. The resource slot names the thing being acted on, such as `poll` or `livestream`.

Most webinar endpoints appear with three variants: the base scope, that scope with `:admin` appended, and that scope with `:master` appended. "Get a webinar" shows all three:

```
webinar:read:webinar
webinar:read:webinar:admin
webinar:read:webinar:master
```

"Most" matters here, because a few endpoints list fewer variants, so check the row for the endpoint you call.